The file exporter and the S3 exporter are two components of the OpenTelemetry Collector's contrib distribution that can keep a lasting copy of telemetry from Claude Desktop on third-party (3P). Claude Desktop on 3P sends session activity to an organization's own collector. Once an administrator adds the file exporter to that collector, it writes the export's logs to a local folder, while the S3 exporter writes them to an S3 bucket. Either set of files can then be used to analyze usage later. The stored records identify each user, so access to them should be restricted.